A developer writing an event parser for her firm's internal dashboard meets a `cmek_preserve` record. She guesses at the fields and labels every such record "reviewed by a person."

That label is unsafe. These are the CMEK content preservation events in Access Transparency on Claude Platform. On July 10, 2026, Anthropic expanded their documentation and clarified that a preservation event is written whether a human reviewer or an automated safety pipeline initiated the preservation. The presence of an event alone doesn't show which one acted.

The same update removed the need to guess at the format. It added a filter example, an example event payload and two preservation reason codes: `policy_violation_investigation` and `csae_report`. Her parser can follow the example payload, recognize both codes, and use a neutral label such as "content preserved."